`/oc-status`, the outside counsel status skill in the litigation-legal plugin of Anthropic's claude-for-legal repository, enforces no minimum email template. If the house tone is "one line, first name, done," the draft honors it and skips the bulleted structure. The style to match is the one recorded in the plugin's configuration file:

```
~/.claude/plugins/config/claude-for-legal/litigation-legal/CLAUDE.md
```